**Classifier blocks versus model refusals on Claude Fable 5**

A classifier block and a model refusal are two different events on Claude Fable 5. The first comes from automated safety checks that run on every request. The second happens when the model itself declines for other policy reasons. In the API response both appear as `stop_reason: "refusal"`, so that field alone does not separate them. The field `stop_details.category`, when present, tells which classifier blocked the request.